`managed_agents/example_data/` is a directory in Anthropic's claude-cookbooks GitHub repository. It holds the small, self-contained inputs that the Claude Managed Agents cookbook notebooks read from; Claude Managed Agents is Anthropic's hosted runtime for stateful, tool-using agents. Every input in the directory is checked in. As a result, someone working through the cookbook can run it end to end without standing up a database, without signing up for an API, and without wiring any credentials beyond `ANTHROPIC_API_KEY`.